**Q: I copied the request from the Claude Cookbook's ElevenLabs voice notebook, but when I ask a follow-up, Claude has no idea what we just discussed. What's missing?**

Conversation state is missing. A production voice assistant built with Claude and ElevenLabs must maintain conversation history across turns so that Claude can reference previous context. The notebook's Python request to `claude-haiku-5-5` sends only the current transcription:

```python
messages=[{"role": "user", "content": transcription.text}]
```

That request suits a single-turn latency measurement, but it contains nothing from earlier turns. The notebook lists conversation state as one of the challenges to solve beyond basic streaming. The Cookbook's complete script, `stream_voice_assistant_websocket.py`, includes Claude streaming with conversation history and a continuous conversation loop.